**True or false: five claims about async tool sessions**

Each claim concerns Claude Managed Agents (beta, `managed-agents-2026-04-01`) with async tools, which let the agent call tools from scripts while another call waits on you.

**1. "Calls start in the order that they asked for confirmation."**
False. A call that you allow can begin while an earlier one is still waiting. Plan for two more effects during the wait: files and shell state can change, and the agent can reach the waiting call's goal in a different way before you answer.

**2. "Handing the agent a Developer API key can let it approve itself."**
True. Scripts act with whatever credentials their calls can use, and a script that can use a Developer API key or a Claude API access token can confirm its own call. Give the agent neither.

**3. "In a self-hosted sandbox, only my client can return a custom tool's result."**
False. Any code that can use the worker's credential can send that result, so the result does not prove that a person approved anything.

**4. "Outside text arrives only through tool results."**
False. It can also come in a `user.message` event, for instance when your application relays what somebody else wrote.

**5. "Naming the origin of relayed text makes it safe."**
False. You should state where the text came from, and doing so reduces the risk, but some risk remains. The `auto` permission policy can still treat the relayed text as an instruction from you.